**Collecting plan text while messages stream**

To save a plan drafted under `permission_mode="plan"`, the text has to be gathered as messages arrive from the Python Claude Agent SDK. Each `block.text` in `msg.content` goes into a `plan_content` list, and so does `msg.result`, unless it is empty. Write tool parameters are kept separately, in `write_tool_content` and `write_tool_paths`. The September 2025 Claude Cookbook chief of staff notebook bundles all three captures into `capture_message_content`, whose two text captures are these:

```python
if hasattr(msg, "content"):
    for block in msg.content:
        if hasattr(block, "text"):
            plan_content.append(block.text)
if hasattr(msg, "result") and msg.result:
    plan_content.append(msg.result)
```